**Q: Anthropic gave us a later date for one particular model. How does that change when we split our traffic, and can we use the model with ZDR sooner?**

For that model, the date is your deadline. A vendor on Claude Platform whose end customers apply for zero data retention (ZDR), and who has a later date from Anthropic for a specific model, separates that model's traffic between the ZDR workspace and the 30-day retention workspace by that date. To use the model with ZDR before then, accept the Platform Zero Data Retention terms. The later date applies to that model only. If you also use other models that the terms cover, separate their traffic before you accept.